No one at a small museum ever wrote a formal guide to how it should sound, yet the education officer keeps hearing that "the designer put something about personality in the files." She wants to know whether that is a likely place to look.

According to the discover-brand skill in Tribe AI's Brand Voice plugin for Claude Cowork, Figma design systems often include writing guidelines alongside visual specs. The skill therefore checks file descriptions and comments for brand context, and it looks for "voice and tone" sections within design system documentation. It also holds that brand personality descriptions in design files reveal voice attributes. If the museum's designer did describe its personality in Figma, that description is the kind of material the skill reads for traits of the brand's voice.